A small-business owner is preparing slides for a January meeting and wants them to look cool, clean and serious, without hiring a designer. One ready-made answer sits in Anthropic's anthropics/skills repository on GitHub. Skills there are folders of instructions, scripts and resources that Claude loads dynamically to improve performance on specialized tasks. The theme-factory skill includes a set of themes, and one of them is Arctic Frost, kept in the file `skills/theme-factory/themes/arctic-frost.md`. The file describes it as "A cool and crisp winter-inspired theme that conveys clarity, precision, and professionalism." That description matches the owner's brief: a wintry feel paired with a precise, professional tone. The same file defines the theme's colors, its fonts and the kinds of content it suits best.